A food bank's volunteer developer keeps a hand-built tally of agent actions that still need a coordinator's attention, and he checks it every few minutes. The tally drifts whenever his script restarts.

Claude Managed Agents (beta) reports this state itself. When a call is still waiting and the session has nothing else to do, the session emits a `session.status_idle` event whose `stop_reason.type` is `requires_action`. Its `stop_reason.event_ids` array lists the calls still waiting on you. Two kinds can appear there: calls that need a `user.tool_confirmation` because their `evaluated_permission` is `"ask"`, and custom tool calls that need a custom tool result from the application. He can also subscribe to webhooks and be notified when a session pauses for input. One exception applies: in a session with async tools the idle event might never come, so calls there are answered when their tool-use event arrives.